**Welcome note for a new engineer on a team using Claude Models on Google Cloud (Anthropic managed)**

Hi Mei,

Here is some background before your first week. Our services call Claude through Claude Models on Google Cloud (Anthropic managed). That product is the Claude API, run by Anthropic and reached through our Google Cloud project. Google Cloud takes care of access and billing.

Because of that arrangement, help comes through two support channels, and you will want both bookmarked. Anthropic Support looks after Claude itself. Google Cloud Support looks after our Google Cloud account, access to the service, and billing.

As a developer you will probably deal with Anthropic Support more often. Its scope includes the models, API errors, and rate limits, and you can reach it from https://support.claude.com/en/articles/9015913-how-to-get-support.

On this product, access comes from IAM (Identity and Access Management) roles granted on the project rather than from API keys. Each identity that calls Claude needs `roles/claude.user`. When you want to know what a role allows, which permissions exist, or which audit log type an API route uses, check the IAM permissions reference at https://platform.claude.com/docs/en/api/claude-models-on-google-cloud-anthropic-managed-iam-permissions. It lists permissions, roles, and audit log types for this offering.

Our subscription came from Google Cloud Marketplace (https://console.cloud.google.com/marketplace), and that is still where the subscription and billing are managed. If someone forwards you a question about a charge, it is a billing matter, so it goes to Google Cloud Support.

See you Monday,
Daniel